`inferenceModels` is the configuration key in which Claude Desktop on 3P (third-party) with Microsoft Foundry lists its Claude model deployments. The entries are deployment names. To get them, the administrator opens the Microsoft Foundry portal for the resource, deploys the Claude models that the organization intends to serve, and records the **deployment name** of each one.